A vendor of library-catalog software ships one assistant, built on `claude-sonnet-5-6`, to customers on different clouds. It hides and reveals a book-renewal tool between turns, and the developer has hard-coded a single beta header after testing only on Microsoft Foundry.

Mid-conversation tool changes, the beta feature that alters tool availability without breaking the prompt cache, have two headers with different reach:

| Platform | `inline-tools-2026-09-15` | `mid-conversation-tool-changes-2026-07-01` |
| --- | --- | --- |
| Claude API | Yes | Yes |
| Claude Platform on AWS | Yes | Yes |
| Claude Models on Google Cloud (Anthropic managed) | Yes | Yes |
| Microsoft Foundry | Yes | Yes |
| Amazon Bedrock | No | Yes |
| Claude Models on Google Cloud (Google managed) | No | Yes |

The header should be chosen per deployment. Amazon Bedrock and Google managed customers need `mid-conversation-tool-changes-2026-07-01`. On the four platforms that accept both, the assistant sends `inline-tools-2026-09-15`.